# Worked example: only the field team keeps Claude on mobile

A company on a Claude Enterprise plan wants its four field technicians to keep using Claude for iOS and Claude for Android with their work accounts, while everyone else loses access to Claude Mobile apps.

The admin's first idea is to set the organization's Mobile app restriction setting to Block all mobile apps and give the technicians a looser role. That fails. When the organization setting and a user's custom roles differ, the most restrictive option applies, so a role can tighten the organization's restriction but never loosen it.

The working approach reverses the idea: leave the organization at No restriction and restrict everyone else through a custom role.

1. In Organization settings > Roles, the admin creates a custom role called Office staff.
2. On the Restrictions tab, the admin selects Block all mobile apps. A new role begins with all the capabilities, connectors, and models the organization allows, and access adds up across custom roles. The admin therefore turns off whatever office staff shouldn't have before saving.
3. The admin clicks "Save."
4. The role is assigned to a group, and everyone except the four technicians is added to that group.
5. On the Members page, each group member's role is changed to Custom. From then on, those people have only the access their custom roles give.

Suppose one office employee also holds a second custom role that has no restriction. That person is still blocked, because a single restricting role is enough.

A Team plan can't use this arrangement, since restricting by role is limited to Enterprise plans.